**Requirements for `deniedModels` and `availableModelsMatch` in Claude Code**

`deniedModels` and `availableModelsMatch`, the two keys that block specific model versions, require Claude Code v2.1.283 or later. They must be set in managed settings. Claude Code ignores them anywhere else and shows a warning. Earlier versions ignore both keys, so an admin who relies on them should also set `requiredMinimumVersion` to keep those versions from starting.